**Why an AI agent's requests to Claude keep growing**

Requests grow steadily while an AI agent built on Claude works through a task. The cause is the way tool use works: whenever Claude uses a tool, the agent follows up with a new request, and all previous tool calls and their results are sent again inside it. One more tool call adds to every later request. After many calls, the accumulated history can become too large for the agent to complete the job. The limit that a developer has to keep each request below is Claude's context window.